**A logging script breaks on missing fields**

Jun wrote a script to trace why each rule file enters Claude's context in his open-source project. It runs as a Claude Code `InstructionsLoaded` hook, which fires when a `CLAUDE.md` or `.claude/rules/*.md` file is loaded. The script expects a `globs` value every time and fails on files loaded at startup.

Three input fields depend on how the file was loaded:

| Field | Meaning | Applies to |
| :- | :- | :- |
| `globs` | Path glob patterns from the file's `paths:` frontmatter, if any | Only `path_glob_match` loads |
| `trigger_file_path` | The file whose access triggered the load | Lazy loads |
| `parent_file_path` | The instruction file that included this one | `include` loads |

Jun changed the script to read `load_reason` first, the field that says why the file was loaded, and to treat these three fields as optional.